**Several Microsoft 365 entries, one tenant**

An organization may have more than one Microsoft 365 entry in Claude Desktop on 3P (third-party) able to reach its tenant. If one of them blocks Purview-labeled content, the administrator has two choices for the rest: copy the tenant's GUID and the label list into each, or delete them from `managedMcpServers`. The entry with the labels must itself identify the tenant by GUID. The attributes involved are `tenantId` and `sensitivityLabels`.

```json
{
  "server": "microsoft365",
  "tenantId": "<tenant-guid>",
  "sensitivityLabels": [
    { "labelId": "<label-guid>", "effect": "block" }
  ]
}
```